**I'm new to Voila and not sure what to type. What sort of requests is the Voila API plugin for Claude meant for?**

The plugin's listing in the Claude plugin marketplace suggests five prompts to try once it is installed:

- "Create a shipment using Smart Shipping to a UK address"
- "How do I set up webhooks for tracking updates?"
- "Show me how to authenticate with the Voila API"
- "List available courier services and pricing for my parcel"
- "Help me integrate Voila with Mintsoft"

Smart Shipping is the workflow that selects a courier automatically, and Mintsoft is one of the third-party platforms the plugin documents. These five are examples, since the listing says you can ask Claude about any Voila API operation.